**Must a verifier be built before asking for full coverage?**

No. A developer might hesitate to tell a reviewer "report everything, a later check will filter" when that later check has not been written. For Claude Sonnet 5, the coverage-oriented review prompt, which asks for all issues including uncertain and low-severity ones and says a separate verification step will do the filtering, can be used without an actual follow-up step. Relocating confidence-based filtering away from the finding step is often beneficial, so a real second stage is worth considering.